Among the plugins offered for Claude on claude.com, the one described as "Fingerprint Device Intelligence" goes by the name Fingerprint. Anthropic's plugin marketplace labels a listing with a developer tier, and a Verified tier means that Anthropic has checked and confirmed the identity of the developer behind the plugin. The Fingerprint listing holds this Verified status.